When an application already knows the ID of a Claude Managed Agents memory store (a workspace-scoped, named container for agent memories) and wants to look that store up, it sends a GET request to the Claude API. The path is `/v1/memory_stores/` followed by the store's ID. This beta operation is named Retrieve a Memory Store, and its route is written in full as `GET /v1/memory_stores/{memory_store_id}`.